After a call with the team that ships a command-line converter, an application security analyst has notes on deployment and a draft threat model full of "unknown" ratings. She has been merging the two by hand. The Claude Cookbook vulnerability detection agent (April 22, 2026, Python Claude Agent SDK, `claude-opus-4-7`) hands that merge to the agent in an interview turn, sent in the same `ClaudeSDKClient` session as the draft. `OWNER_ANSWERS` holds the owner's replies; section 4 is the threats table and section 5 the open questions:

```python
INTERVIEW_PROMPT = f"""\
The application owner has now answered your open questions:
{OWNER_ANSWERS}
Refine the threat model: update likelihood and impact in section 4 using the
owner's answers, resolve every item in section 5 that the answers cover, and
add any new threats the deployment context implies. Keep the same schema, then
write the refined model to `THREAT_MODEL.md` in this directory.
"""
```

The refined file lands in the target directory.